**Same two jobs, four spellings in Claude's legal summarization code**

Anthropic's legal summarization example for the Claude API splits its work between a function that summarizes one text and a function that chunks a long document and combines the chunk summaries. Only the spelling of their names shifts with the language. C# capitalizes the first letter, giving `SummarizeDocument()` and `SummarizeLongDocument()`. PHP adds a dollar sign: `$summarizeDocument()` and `$summarizeLongDocument()`. Java, Go and TypeScript share `summarizeDocument()` and `summarizeLongDocument()`. Python uses underscores, so its pair is `summarize_document()` and `summarize_long_document()`.